An `Activity` record is one event in the Compliance API Activity Feed. It has fields such as `id`, `created_at`, `organization_id`, `organization_uuid`, `type`, and an `actor` object. This example of type `claude_chat_created` has a `user_actor` and also includes `claude_chat_id` and `claude_project_id`:

```json
{
  "id": "activity_01DeFgHjKmNpQrStUvWxYzAb",
  "created_at": "2026-04-10T08:09:10Z",
  "organization_id": "org_01Wv6QeBcDfGhJkLmNpQrSt8",
  "organization_uuid": "abcdef01-2345-6789-abcd-ef0123456789",
  "actor": {
    "type": "user_actor",
    "email_address": "user@example.com",
    "user_id": "user_01TuVwXyZaBcDeFgH2JkLmN4",
    "ip_address": "192.0.2.34",
    "user_agent": "Mozilla/5.0..."
  },
  "type": "claude_chat_created",
  "claude_chat_id": "claude_chat_01CdEfGhJkMnPqRsTuVwXyZa",
  "claude_project_id": "claude_proj_01KGp4eZNug9ri4kE35RSppq"
}
```